**Auto mode in long Claude Code conversations**

Auto mode in Claude Code has a client-side safety classifier, and a conversation can grow too long for that classifier to review. Claude Code 2.1.288, released October 2, 2026, improved the handling of this case by compacting the conversation. Previously, auto mode had prompted for every tool call or failed every tool call at that point.